Wiping the credentials of a departed Docker Compose install of a Claude Enterprise MCP tunnel should not harm any similarly named directory. For that reason, spell out the whole location of the install's `data/` directory instead of a short relative name. If the certificate authority (CA) was moved to a new first host, confirm that it arrived beforehand. Then, for the departing install alone, use `sudo rm -r`:

```bash
sudo rm -r /path/to/mcp-tunnel/data
```